**What are "reasons" in Security Center?**

*Saw the word "reasons" on the claude.ai Security posture page. Separate thing from comments? Owner-only?*

Reasons are a kind of comment. On the Security posture page, which is headed **Security Center**, the term means a comment on an accepted risk for an automatic control or an information-only control.

They are not Owner-only. A member with **Can view** or **Can manage**, the two settings in a custom role's **Security posture** row, sees every comment that the page displays to an Owner, and reasons are among them. That holds for reasons another member saved and for those saved before the member was given access, since role has no effect on which comments the page displays.